# Test plan: fixtures every Inference hooks server should pass

Before an AI security server starts enforcing, it should handle the input shapes below. Inference hooks are available only to Claude Enterprise organizations. Anthropic sends the server a signed JSON request, called a frame, and waits for an allow or deny verdict. Build one fixture per row.

| Fixture | What a correct server does |
| --- | --- |
| `actor.groups` is `[{ "name": "Finance" }]` | Reads one group name from each object. The groups may have been created in claude.ai or provisioned by the identity provider. |
| `actor.groups` is `[]` | Concludes that the user belongs to no group. |
| `actor.groups` is `null`, or the key is missing | Applies its default policy for unknown membership and does not take the `[]` path. |
| `actor.id` is `null` | Expects unknown groups as well. Connection tests and many Claude Tag requests look like this, and a failed group lookup at Anthropic also leaves the groups unknown. |
| An image `attachment` block with `file_name` and `text` set to `null` | Parses it without error. |
| Two `user` entries in a row in `messages` | Accepts the order, since a turn is dropped when all of its blocks are excluded. |
| `source.client` is `null` or missing | Uses a default policy. Any app can produce this, mobile apps included, and so can connection tests, scripts and scheduled runs. |
| `source.client` holds a value never seen before | Handles it as `null`. |
| `source.client` is `"cli"` while the user is on a phone | Tolerates it, because a session on a computer controlled from a phone can report the computer's value. |

When generating null variants of content blocks, leave four fields populated: `type`, the `text` of a `text` block, and the `content` and `is_error` of a `tool_result` block. Every other block field can be `null` when its value isn't known.